Priya manages a small print shop and asks which kinds of messages will follow the owner's saved writing style. In Anthropic's Small Business plugin, that style lives in the shared file `voice-profile.md`, and eleven skills read it before writing in the owner's name:

| Skill | Writes |
|---|---|
| `outreach-composer` | Prospect outreach and follow-up sequences |
| `speed-to-lead` | Instant replies to inbound inquiries |
| `invoice-chase` | Overdue-invoice reminders |
| `review-reputation` | Public review responses and win-back offers |
| `inbox-manager` | Email replies and drafts |
| `social-content-engine` | Post captions and copy |
| `ticket-deflector` | Customer service replies |
| `hiring-screener` | Candidate responses and rejections |
| `grant-rfp-writer` | Cover letters and application prose |
| `inventory-planner` | Vendor emails and PO cover notes |
| `lead-triage` | Follow-up drafts |

Because all eleven read one file, the shop's rejection letters, review responses and paper-supplier emails share one voice.